A Claude Tag plugin, a packaged set of skills, can be added through a bundle or together with a connector. For the bundle route, open the bundle's page, click **Add** under **What's in it**, and choose **Plugin**; the plugin then applies wherever that bundle applies. For the connector route, when a connect form shows a checkbox to include the service's plugin, leave it selected. Sessions in the Slack channels where a plugin is added pick it up automatically.